Where a plugin's users work affects which of its parts load for them. A Claude Code plugin can bundle component types such as skills, subagents, hooks, monitors and MCP servers, and a successful load in Claude Code shows only what Claude Code itself picks up. For people who use the plugin outside Claude Code, a different set of components loads. The two places where this applies are claude.ai and Cowork.